Before letting her staff rely on an AI assistant for tax prep, Nadia, who manages a bookkeeping practice, wants to see what a finished result looks like and which mistakes the designers anticipated.

Three files in the tax-season-organizer skill of Anthropic's small-business plugin address that. `reference/gotchas.md` lists Good / Bad patterns for common failure modes. Two worked examples cover the skill's two modes: `reference/examples/quarterly-estimate.md` is a worked quarterly estimate, and `reference/examples/year-end-1099.md` is a worked year-end 1099 prep. All three are listed among the skill's reference files, and the skill itself sits at `small-business/skills/tax-season-organizer/SKILL.md` in the GitHub repository anthropics/knowledge-work-plugins.

Nadia can read the gotchas file to learn the known failure modes, then read the example that matches the job at hand, either estimated payments or contractor 1099s. The skill's output is prep material for an accountant's review, not tax advice.